`company-profile.md` is a profile shared by the claude-for-legal plugins, and the `employment-legal` plugin's `cold-start-interview` skill looks for it here:

```
~/.claude/plugins/config/claude-for-legal/company-profile.md
```

If the file exists, the skill shows a one-line confirmation and, once the user confirms, skips the company questions. If it doesn't, the skill asks those questions and writes the profile, following the template at `references/company-profile-template.md` in the plugin root. The other legal plugins can then read it and skip the same questions.